**Thoroughness levels for Claude Code's Explore subagent**

The thoroughness level is something Claude specifies each time it invokes Explore, the built-in Claude Code subagent for searching and analyzing codebases. There are three levels:

- **quick**, for targeted lookups
- **medium**, for balanced exploration
- **very thorough**, for comprehensive analysis

Claude states the level when it delegates the search to Explore.